**`span.model_request_end` among the Claude Managed Agents stream events**

Among the events on a Claude Managed Agents session stream, `span.model_request_end` is the one on which usage lands. A client that tracks usage watches for this event type and reads the figures from it. The job is distinct from that of `session.status_idle` and `session.status_terminated`, which tell the event loop when to stop, and from tool-use events, which may call for a reply.